Some tool failures are easier to show than to describe, such as a page whose layout collapsed during a test. The Claude API won't take a picture in an error result: such results are rejected unless their content is a string or text blocks. A developer using the Anthropic TypeScript SDK therefore skips throwing `ToolError` in this case. The tool hands the image back as the return value of its `run` function, for example `[{ type: "image", source: { type: "base64", data: result.screenshot, media_type: "image/png" } }]`, where `result.screenshot` holds the base64 data.